Students paste links into a tutoring agent that Mei maintains for an evening language school. She wants lessons to stay with the course material, so the agent should not open addresses that students type into chat. She is also unsure what format the setting takes.

The Claude Managed Agents beta API covers this with `BetaManagedAgentsWebFetchURLSourceUserInputParams`, which controls whether URLs in the text of user messages may be fetched by the web_fetch tool. A request can give the value in four ways: the string "all", the string "none", or either of these objects:

```json
{"type": "all"}
```

```json
{"type": "none"}
```

Mei chooses "none". Responses use the object form, so even if she sends the plain string, the value comes back as `{"type": "none"}`. Any code of hers that reads the setting from a response should expect an object.